# Release checklist: deploying a Claude API agent update while conversations are in flight

A deployment changes the code that builds requests for conversations that already hold `thinking` blocks. The Claude API's preserved-thinking *prefix check* verifies that the conversation before each replayed block is unchanged, so each item in the release is weighed against it.

- [ ] **The tool registry now sorts alphabetically.** This ships safely if no definition changed. The check treats `tools` as a name-keyed set and disregards position.

- [ ] **A new deferred tool joins the catalog.** Adding a tool with `defer_loading: true` is harmless as long as nothing has referenced it yet:

```json
{
  "name": "export_report",
  "description": "Export a report as CSV.",
  "input_schema": {"type": "object"},
  "defer_loading": true
}
```

- [ ] **Caching was retuned.** New, shifted or deleted `cache_control` markers do not affect the check, wherever they are in the request. A separate rule still applies when defining tools in a message under the `inline-tools-2026-09-15` beta: `cache_control` never goes on a deferred definition.

- [ ] **The release changes request headers.** Headers lie outside the compared prefix. The item to inspect is a beta that makes the API inject a tool server-side, as code execution and the web-search fallback do. Such a beta changes the tool set although the body stays identical.

- [ ] **The history builder was refactored.** Confirm that mid-conversation `role: "system"` messages and cleared turn-scoped messages still come out at the same positions with the same content. They pass the check only when left in place and replayed verbatim.